Raj fixes GitHub issues all week and keeps pasting the same instructions into Claude Code, editing the issue number each time. A skill with the `$ARGUMENTS` placeholder removes that edit, because Claude Code replaces the placeholder with whatever follows the skill name:

```yaml
---
name: fix-issue
description: Fix a GitHub issue
disable-model-invocation: true
---

Fix GitHub issue $ARGUMENTS following our coding standards.
```

When Raj types `/fix-issue 123`, Claude receives `Fix GitHub issue 123 following our coding standards...` with the number filled in.

Arguments are not limited to people. Both the user and Claude can pass them when invoking a skill, although in this example `disable-model-invocation: true` keeps Claude from invoking `fix-issue` on its own.